**Q: I see two geography-sounding fields in our Claude org settings, one about US-only and one about location. Are they related?**

They describe different things. Both are booleans from the Claude Compliance API's `GET /v1/compliance/organizations/{organization_id}/settings`. `us_only_inference_enabled` ("US-only inference") is about where the model runs: it reports whether inference runs only in the United States. It is reported for Claude Enterprise organizations and shows whether the arrangement is in place at the organization level. `location_metadata_enabled` ("Location metadata") is about where the member is: it reports whether Claude can use members' approximate location, meaning a city or region. One concerns the place of processing, and the other concerns information available to Claude about the user.